**Two checks ahead of renewing a tunnel's server certificate**

Is the data directory still there, and did the most recent setup run succeed? Answer both before you renew an expired or unrenewed server certificate on a Claude Enterprise MCP tunnel. The first question concerns Docker Compose: losing everything in `data/` means you must recreate that directory first, and one clue is Docker reporting `bind source path does not exist`. The second applies when the setup component issues the certificate, where a failed last run calls for running setup again.